**Q: I write everything in snake_case out of habit. I assume the TRES GraphQL API doesn't care how I case my variable keys when I trigger a commit?**

It does care. According to the tres-data-collection-commit skill in the TRES Finance plugin for Claude Code, the TRES GraphQL API rejects snake_case variable keys. Every key must be camelCase. For the `triggerCommit` mutation, which starts on-chain data collection (a commit) in Tres Finance, that means writing the two variables exactly as `balancesOnly` and `internalAccountIds`. The first chooses between a balances-only run and full data collection, and the second selects the wallets. Underscore-separated versions of those names are rejected, so match the casing in the mutation's declaration:

```graphql
mutation TriggerCommit(
  $balancesOnly: Boolean
  $internalAccountIds: [ID]
) {
  triggerCommit(
    balancesOnly: $balancesOnly
    internalAccountIds: $internalAccountIds
  ) {
    status
    message
    commitId
  }
}
```